Suppose an LLM gateway for Claude Code accepted your routing test with the gateway's administrative or test key, and the same request now returns `401` with a freshly issued developer key. Either that key is incorrect or the gateway hasn't put it into effect yet. A working key instead produces `200` and a body with a `content` field, proof that the request arrived and was forwarded. The request that yields these results is a one-token `POST` to `/v1/messages`, shown here in PowerShell with a placeholder address and key:

```powershell
Invoke-RestMethod -Method Post -Uri "https://llm-gateway.example.com/v1/messages" `
  -Headers @{ "Authorization" = "Bearer <developer-key>"; "anthropic-version" = "2023-06-01" } `
  -ContentType "application/json" `
  -Body '{"model": "claude-sonnet-4-6", "max_tokens": 1, "messages": [{"role": "user", "content": "."}]}'
```